Two of three changes are done for a solar installer's site-survey assistant: the proxy has an `auth` route, and the login server publishes tunnel addresses for its token and registration endpoints. The tool server, though, still advertises the old public login address, which an IP allowlist closes to Anthropic's back end.

The remaining step for OAuth through MCP tunnels on Claude Platform (research preview) is on the MCP server. Its `/.well-known/oauth-protected-resource` response should name the tunnel hostname as the authorization server:

```json
{
  "resource": "https://mcp.<tunnel-domain>",
  "authorization_servers": ["https://auth.<tunnel-domain>"]
}
```

`resource` carries the MCP server's tunnel address, and `authorization_servers` is an array holding the tunnel issuer. With all three pieces in place, Anthropic's back end gets the discovery documents, `/token` and `/register` through the tunnel, while surveyors' browsers still request `/authorize` on the existing hostname.